Claude Sonnet 5.5 at `high`, its default effort, made no use of an available advisor in a check Anthropic ran on September 24, 2026. The advisor was Claude Opus 5.5, offered through the advisor tool, which lets the model doing the work consult a second model. The check made one attempt on each of 20 SWE-bench Pro problems. Adding the system prompt suggested for coding tasks with the advisor tool didn't change the result: there were no consultations with it or without it.